A newsroom's fact-checking dashboard keys its worker cards by agent name and tries to sort them into columns by stage. Cards overwrite each other, and the developer can't find a field linking a worker to a stage.

Both symptoms match how workflow runs behave in Claude Managed Agents (beta). A run executes an agent-written program in phases, and each of its agents works in a session thread. No event or field says which phase a thread works in. Threads of the same run can also share an `agent_name`, which explains the collisions.

The fix has two parts. Cards are keyed by `session_thread_id`, which tells threads apart. Progress is drawn separately from the phase events, `workflow_run.phase_started` and `workflow_run.phase_ended`, without assigning threads to phases.